**The `--bare` flag for `claude -p`**

`--bare` starts Claude Code so that it skips the project's hooks, skills, custom commands, subagents and `.mcp.json` servers, which is useful before running `claude -p` in a repository you didn't write. The flag doesn't block everything. The project's `env` block still applies, as do helpers such as `awsAuthRefresh` in its settings files. With `--bare`, Claude Code reads `apiKeyHelper` only from `--settings`.

```bash
claude -p --bare
```